**Case notes: from query to chart with claude-tag-plugins**

An analyst wants Claude Tag (@claude) to pull numbers and chart them. The plugins in the GitHub repository anthropics/claude-tag-plugins cover each stage.

*Getting warehouse data.* The choice depends on which warehouse the company runs. The snowflake plugin executes SQL statements, polls for and fetches results, and covers warehouses. The redshift plugin runs SQL, polls results, and lists schemas and tables. The bigquery plugin runs SQL, lists datasets and tables, fetches schemas and manages jobs.

*Getting customer data.* Two plugins reach CRM (customer relationship management) systems. With salesforce, the agent can query records, do CRUD on objects, describe schema and make composite requests. With hubspot, it works on contacts, companies, deals and tickets, along with CRM search and associations.

*Drawing the chart.* Tabular data is the input for claude-tag-data-viz, which composes polished charts. Three output formats are available: PNG, SVG and self-contained interactive HTML. This plugin ships a Python charting kit instead of curl scripts.

*A failed local test.* The analyst tries one of the repository's bundled scripts in local development and receives `401`. The scripts send an `Authorization: Bearer ${TOKEN}` header, and outside the runtime that injects credentials the token is unset or holds a placeholder, so the request is rejected. CI without configured secrets gives the same result. The README warns never to commit real credentials and says to supply them through the runtime's secret injection mechanism.